A `tls handshake failed` entry in the proxy logs of an MCP tunnel on Claude Platform (research preview) calls for three certificate checks:

- The server certificate has not expired.
- The certificate's Subject Alternative Name matches `*.<tunnel-domain>`.
- The CA that signed it is registered with Anthropic for this tunnel.

The proxy writes this entry when Anthropic rejects its certificate during inner TLS, the TLS session from Anthropic to the proxy.